Twenty tools give Claude its reach into a user's Mixpanel data. Their subjects range from dashboards, reports and queries to tags, issues, events, properties and projects, and they also include the Lexicon URL and user replays data. All 20 belong to the Mixpanel connector, an integration listed in the Claude marketplace on claude.com.